When the defaults of Claude Code's auto mode classifier overlook a destructive risk particular to your environment, describe it in `autoMode.soft_deny`, keeping `"$defaults"` so the built-in rules remain:

```json
{
  "autoMode": {
    "soft_deny": [
      "$defaults",
      "Never run database migrations outside the migrations CLI, even against dev databases"
    ]
  }
}
```

If the action should stay blocked despite a user's request, it belongs in `autoMode.hard_deny`. The opposite problem is a routine operation, like a deploy to an isolated staging namespace, that gets flagged again and again with no default exception covering it. The field for that case is `autoMode.allow`.